# Resumable Messages: status, models, and platforms

Resumable Messages is a beta feature of the Claude Messages API. When a response stops before the turn is finished, it can return a resumption token, and a later request, called the resuming request, sends that token back to continue the turn. A request enables the feature with the beta header `resumption-2026-10-08`.

Enabling it changes which instructions apply. Other Claude features document their own steps for handling particular stops. For a request that enables Resumable Messages, the Resumable Messages rules replace those steps for the same stop.

Fourteen models support the feature:

- **Fable:** `claude-fable-5-2`, `claude-fable-5-1`, `claude-fable-5`
- **Mythos:** `claude-mythos-5-2`, `claude-mythos-5-1`, `claude-mythos-5`
- **Opus:** `claude-opus-5-6`, `claude-opus-5-5`, `claude-opus-5`, `claude-opus-4-8`
- **Sonnet:** `claude-sonnet-5-6`, `claude-sonnet-5-5`, `claude-sonnet-5`
- **Haiku:** `claude-haiku-5-5`

The beta is offered on the Claude API, Amazon Bedrock (`bedrock-mantle` and `bedrock-runtime`), Claude Platform on AWS, Claude Models on Google Cloud in both the Anthropic managed and Google managed forms, and Microsoft Foundry. AWS GovCloud is excluded from Amazon Bedrock availability. On `bedrock-runtime`, the feature works through the InvokeModel API, streaming or not, and does not work through the Converse API.

A cloud platform receives the beta header in the way that platform accepts beta features. The resumption token also counts toward that platform's request size limit.